**I assumed that downloading Zoom's pricebook would fall under the Zoom Commerce file scope, since it comes as a file. Is that correct?**

No. The pricebook download belongs to the Zoom Commerce Product Catalog group, and the granular OAuth scopes reference in the Zoom plugin for Claude (anthropics/knowledge-work-plugins) assigns it `zoom_commerce:read:product_catalog:admin`. That one scope covers all three Product Catalog endpoints: getting the details for a Zoom product or offer, getting the pricebook in a downloadable file, and getting the Zoom Product Catalog for a Zoom Partner. The file scope, `zoom_commerce:read:file:admin`, is listed for something else, namely files associated with a quote or deal registration.